**Q: A contributor ladder is a process, not code. What did "implementing" it involve for MCP?**

SEP-2148, "MCP Contributor Ladder" (a Process SEP created 2026-01-15, status Final), listed three steps to carry out upon acceptance in the Model Context Protocol project:

1. Add the contributor ladder to `docs/community/contributor-ladder.mdx`.
2. Create nomination issue templates in `.github/ISSUE_TEMPLATE/`.
3. Update the format of `MAINTAINERS.md` to reflect role distinctions.

For the second step, the proposal supplied checklist templates for nominating a Member, a Maintainer, and a Community Moderator. `MAINTAINERS.md` is one of the contributor lists through which the community recognizes people. Because the SEP is a historical record of the accepted design, it does not reflect anything changed after finalization.